**The horizontal bar example in fsi-strip-profile**

The fsi-strip-profile skill, part of the investment-banking plugin in Anthropic's anthropics/financial-services repository, shows how to draw a horizontal bar chart with PptxGenJS, the library it uses to build slides. The chart type is `pptx.charts.BAR`, and the option `barDir: 'bar'` is added to it. Values are displayed on the bars through `showValue: true`, and `dataLabelFormatCode: '$#,##0.0B'` formats those labels. The figures below are sample data.

```javascript
slide.addChart(pptx.charts.BAR, [{
  name: 'FY2024 Revenue by Region',
  labels: ['North America', 'EMEA', 'China', 'APLA'],
  values: [21.4, 13.6, 7.6, 6.7]
}], {
  barDir: 'bar', showValue: true,
  dataLabelFormatCode: '$#,##0.0B'
});
```